What controls the actions that Claude can take in AppFolio on someone's behalf? The answer given in the Claude marketplace is the person's own AppFolio user permissions, which are said to govern all activity securely. That statement appears in the listing for the connector that links Claude to AppFolio, named AppFolio Realm-X.